Every Friday, a site foreman named Deniz collects a stack of phone photos of delivery notes from his crew. Dragging each picture into a chat window one by one so an assistant can look at it takes most of his lunch break.

With the PaperOffice plugin from the Claude marketplace, that step goes away for documents kept in PaperOffice, a document management system. Deniz connects his company account, and Claude works on the business documents in place. PaperOffice's listing names invoices, contracts, delivery notes, HR files, scans and phone photos among them. It states "No uploads into the chat": the documents stay in PaperOffice while Claude works with them there. For Deniz, a request such as "Check this delivery note against the order" refers to files already in the account.